# Zero data retention with Full content tracing

Zero data retention doesn't rule out Full content, the OpenTelemetry content mode that adds model prompts and responses to spans. For Messages API requests, the Claude API keeps the exported content only in memory until it delivers that content to the trace destination. Claude Managed Agents is a different case: it isn't eligible for zero data retention, and its data retention stays the same when you use OpenTelemetry.